Turning the Model Context Protocol's in-progress values workshop into a public artefact is the one piece of listed work that the MCP Governance Working Group's charter shows as In progress rather than in Planning. The result is meant to appear under `docs/community/`, with 2027-02-28 as the date the group is aiming for. The charter tracks this effort as the community values doc and names Sarah Novotny, the interim Lead, as the person championing it.